**ZDR eligibility starts with storage**

ZDR (zero data retention) eligibility is tied to what a Claude API or feature has to store, and those needs differ from one to the next. A feature that does not require customer prompts or responses to be stored might be eligible, though "might" is not a guarantee. A feature that necessarily requires storage is handled differently: Anthropic designs it for the smallest possible retention footprint.